A backend engineer reloads an old research chat, sees the summary card reappear under the brief, and goes looking for the place where it was saved. There is none. In Anthropic's Chat SDK × Claude Managed Agents quickstart (`managed-agents/chat-sdk` in `anthropics/claude-quickstarts`), the card that closes a research turn is never stored.

Transcripts replay from the Managed Agents session's event log. The card is not an `agent.message` event, so it does not exist in that log. When a chat is reopened, the `/api/history` route derives the card again from what the log does hold: the `agent.tool_use` events and the `processed_at` timestamps for each turn. The quickstart's `skill.md` calls this "a nice proof that the event log really is the single source of truth", and lists it as a detail worth keeping for anyone copying the pattern.